**Fixing a plugin adds a version instead of overwriting one**

Correcting a mistake in a Claude Enterprise plugin never alters what was stored earlier, because versions are immutable. A fresh upload from the Plugins API, from claude.ai or from a Git synchronization always produces another version. As the history grows, two questions have separate answers: which version is the newest, and which one do members get? The plugin answers the first in `latest_version_id` and the second in `served_version_id`.